**My curl call to Claude's count_tokens on Amazon Bedrock uses my Anthropic API key as a bearer token. Isn't that how it's done?**

That is the pattern for `api.anthropic.com`. The Amazon Bedrock version of the beta count_tokens request is signed with AWS SigV4, the AWS request-signing scheme, using your AWS credentials. In curl it takes three pieces:

```bash
curl https://bedrock-mantle.$AWS_REGION.api.aws/anthropic/v1/messages/count_tokens \
    -H 'Content-Type: application/json' \
    -H 'anthropic-version: 2026-10-21' \
    --aws-sigv4 "aws:amz:$AWS_REGION:bedrock-mantle" \
    --user "$AWS_ACCESS_KEY_ID:$AWS_SECRET_ACCESS_KEY" \
    -H "x-amz-security-token: $AWS_SESSION_TOKEN" \
    -d '{"messages": [{"content": "Hello, world", "role": "user"}], "model": "anthropic.claude-opus-5-5"}'
```

The `--aws-sigv4` flag names your region and the `bedrock-mantle` service. Your access key ID and secret, joined by a colon, go in `--user`, and the session token travels in the `x-amz-security-token` header.